**The Invites resource of the Claude API**

Anthropic's Claude API groups a set of organization endpoints under the path `/v1/organizations`. One of them is the Invites resource, which handles invitations to join an organization. It has four operations, and they share two paths: a collection path, `/v1/organizations/invites`, and an item path that adds an invite's ID, `/v1/organizations/invites/{invite_id}`.

```
POST   /v1/organizations/invites              Create Invite
GET    /v1/organizations/invites              List Invites
GET    /v1/organizations/invites/{invite_id}  Get Invite
DELETE /v1/organizations/invites/{invite_id}  Delete Invite
```

Two operations act on the collection path. Create Invite is a POST request, and it invites a user to join the organization by email. List Invites is a GET request to the same address, and it lists the invites that belong to the organization.

The other two operations act on one invite, named by `invite_id`. Get Invite uses GET to retrieve that invite by its ID. Delete Invite uses DELETE, and its documented purpose is to delete a pending invite.

The resource also defines a type called `OrganizationInviteActor`. It is a union type, meaning that a value takes one of several alternative shapes. Three of its variants are `OrganizationInviteUserActor`, `OrganizationInviteServiceAccountActor` and `OrganizationInviteAdminAPIKeyActor`, and two more variants complete the union, for five in all.